**I was going to set aside an afternoon for the "Introduction to agent skills" course on Claude Academy so I can add the completion badge to my profile. How long does it really take?**

An afternoon is more than the listed time: the course has 6 lessons and runs about 1 hour. The badge part of your plan won't work, though, because "Introduction to agent skills" does not award a completion badge. What you get from the hour is the content itself, which covers how to teach Claude Code your standards once with skills (guidance written in a SKILL.md file) so that it applies them consistently.